Imagine that you want to end an older connection that you stored for a customer while leaving a newer one on the same user profile alone. Calling the Claude API unlink endpoint, `POST /v1/user_profiles/{id}/unlink`, would end both, and so would revoking by `user_profile_id`. The back-end call that removes only the older one in Linked billing, a beta feature of Claude Platform OAuth, is a revocation request to `auth.claude.com` naming its `connection_id`.